A platform's EFS bucket and encryption key are set per region for its Google Cloud project, and all end customers in that project use them in common. This holds for Enterprise Frontier Safeguards (EFS, in beta) on Claude Models on Google Cloud (Google managed). If the `us` bucket becomes unavailable, for example, each end customer who uses that bucket is affected. Anyone who doesn't use it is untouched. The same reach applies when a key becomes unavailable.